**Six bottlenecks in the month-end close**

A month-end close can stall for recurring reasons. The close-management skill, part of the finance plugin in Anthropic's knowledge-work-plugins GitHub repository, names six common bottlenecks and pairs each with a root cause and a solution. The skill does not provide financial advice, and it says that qualified financial professionals should review all close activities.

Two of the bottlenecks come from waiting on someone else. Accounts payable (AP) accruals, which on the first day of the close cover goods and services received but not invoiced, run late when the team waits for departments to confirm their spend. The skill recommends continuous accrual estimation and cut-off deadlines. Intercompany delays arise while the team waits for a counterparty's confirmation, and the proposed fix is to automate intercompany matching and set stricter deadlines.

Another two come from work that is repeated each month. Manual journal entries slow the close because recurring entries are prepared by hand every time, so the standard recurring ones should be automated in the ERP (enterprise resource planning) system. Reconciliations are slow when they start from scratch each month, which continuous or rolling reconciliation addresses.

The remaining pair concern problems that surface late. Management review changes occur when large adjustments are found during that review. Here the skill advises improving the preliminary review process and empowering the team to catch issues earlier. Missing supporting documents lead to a scramble for documentation at close, and the solution is to maintain documentation throughout the month.